**Session says `running`, nothing has come through for ages. Hung?**

Possibly the agent stopped. In Claude Managed Agents with async tools, a refusal or an error can stop the agent while its scripts stay open. Only an idle event reports a refusal, and that idle might never come. A quiet `running` session can need a `user.message` or a `user.interrupt`; the interrupt ends the open scripts.

Read `session.error` events, and check every idle for a refusal, including idles whose stop reason is `requires_action`. In Python:

```python
if event.type == "session.error":
    print(event.error.message)
elif event.type == "session.status_idle":
    if event.stop_details and event.stop_details.type == "refusal":
        print("Stopped by a refusal")
```

Keep reading the stream after an error, since scripts can still be open.